Volunteers at an animal shelter use an agent on Claude Managed Agents to write adoption listings. A coordinator corrected it on Tuesday for calling a nervous dog "shy," since the shelter prefers "needs a quiet home." By Thursday the agent made the same slip again.

The cause is how sessions work: each Managed Agents session starts with a fresh context by default, and any state the agent built up is gone when the session ends. A memory store, a beta feature, lets the agent carry information across sessions, including user preferences, project conventions, prior mistakes and domain context. The shelter's wording rule and the earlier correction both fit. The developer creates a store and attaches it when each session is created:

```python
store = client.beta.memory_stores.create(
    name="Listing Conventions",
    description="Preferred wording and past corrections for adoption listings.",
)
```